Reviewing a single Claude setting against Anthropic's guidance raises a few questions: what is it set to now, what value is recommended (if a recommendation exists), did it pass, and where can it be changed? Organizations on Claude Enterprise get those answers for every control on one page in Organization settings, the security center.